**MCP Inspector**

The MCP Inspector is an interactive testing UI for Model Context Protocol (MCP) servers. It is transport-agnostic, so it connects both to servers that use the stdio transport and to servers that use Streamable HTTP. Once connected, a developer can invoke the server's tools, prompts and resources and watch the notification stream. The MCP ecosystem also offers server logging and client developer tools for debugging, but the Inspector is the recommended first stop.